Every morning, Tomás, an account manager at a software firm, checks who a customer is, opens their unresolved issues and leaves a comment for the next colleague. He would like to try an agent that handles this routine, and he is attending the Agent SDK workshop (anthropics/agent-sdk-workshop).

His match is the `support` tool category, a pre-built group of tools that is useful for customer support and account management agents. It contains four tools: `lookup_customer`, `get_ticket`, `list_open_tickets` and `add_ticket_note`. Tomás turns it on in his breakout's Python `config.py`:

```python
TOOL_CATEGORIES = ["support"]
```

The category reads from `customers.json` and `tickets.json`, so those two files hold the customers and tickets that his agent sees. Full tool names include the category, as in `mcp__support__lookup_customer`.